When Helm stops with `chart reference digest mismatch` on a Claude Enterprise MCP tunnel, verify the chart version and digest in your command against your records or the MCP tunnel releases page. Ignore the registry's digest shown in the error, which can belong to a replaced chart. If version and digest both check out, contact your Anthropic account team. An urgent change can go ahead meanwhile: drop `:<chart-version>` from the chart address and keep the digest that you verified.